# Relative Scores: What 97.2% Means in Claude's Multilingual Benchmark

Claude Opus 5.6 scores 97.2% on Yoruba in Anthropic's multilingual results. That number is not the share of questions answered correctly. It is the model's Yoruba score expressed as a percentage of the same model's English score, which is why English reads 100% for every model.

The test is Global-MMLU, an extension of the MMLU (Massive Multitask Language Understanding) test set to 42 languages. Scores are zero-shot, so the model answers without example questions in the prompt. Across the 14 non-English languages that Anthropic publishes, the spans are:

| Model | Highest | Lowest |
| --- | --- | --- |
| Claude Fable 5.2 | 99.8% (Spanish) | 98.5% (Yoruba) |
| Claude Opus 5.6 | 99.6% (Spanish) | 97.2% (Yoruba) |
| Claude Sonnet 5.6 | 99.2% (Spanish) | 95.0% (Yoruba) |
| Claude Haiku 5.5 | 98.1% (Spanish and Brazilian Portuguese) | 87.0% (Yoruba) |

Because each row has its own English baseline, the table should be read along a row. It shows how languages compare inside one model and is not meant for ranking the models. Small gaps also carry little information: a difference under about 1 percentage point falls within measurement noise. Claude Opus 5.6's 99.6% for Spanish and 99.3% for Italian are therefore too close to separate, whereas its 2.4-point distance from Spanish to Yoruba is larger than that margin.

Two measurement conditions apply to every figure. All runs used adaptive thinking with the effort level set to `max`. Questions that safety classifiers blocked, or that received no answer, were left out of the scoring, and these exclusions amount to at most 1.7 percent of the questions behind any one score.